**Output formats and forced tools rule out continuing a refusal**

A refused Claude request with `output_config.format`, or with a `tool_choice` of `any` or `tool`, can't redeem its fallback credit token (beta `fallback-credit-2026-07-01`) by appending the partial response. Remove the assistant message and send the original body. The two 400 messages are:

```text
fallback_credit_token: the appended-assistant retry form is not available for requests with output_format set; resend the original request body (without the appended assistant message) to redeem this token.
```

```text
fallback_credit_token: the appended-assistant retry form is not available for requests with a forced tool_choice; resend the original request body (without the appended assistant message) to redeem this token.
```